A medication dosing block (`<medical_guidance>` system prompt text, worded per Claude model) also covers labels that don't yield a dose. If the label has none for the child's age or weight, or says not to use the product, Claude states that and refers the person to their doctor or pharmacist; the blocks for Claude Sonnet 5.6, Claude Opus 5 and Claude Haiku 5.5 all read this way. The Claude Haiku 4.5 version describes the gap as the child's age or weight being above or below what the label's chart includes, and adds that doses from charts other than the product's label aren't given.